The before and after states of a user's personal setting are reported in Anthropic's Compliance API as `previous_value` and `current_value`, either of which may be missing or null. Their data type depends on the setting named in the entry's `type`. On-off settings like `analysis_tool_enabled`, `chat_suggestions_enabled`, `latex_enabled` and `artifacts_enabled` use booleans, whereas `display_name` and `full_name` use strings. Some of these settings, such as `full_name`, are outside the currently recorded set and may show up in older events. In results from `GET /v1/compliance/activities`, the entries are collected in `updates`, a required array on `claude_user_settings_updated` activities.